Owen runs the office at a home renovation company, and this afternoon he plans to send reminders about a single missing document. He does not need a full profile of each subcontractor, only the names of those whose proof of insurance is still missing from their onboarding.

The Wingspan plugin for Claude includes a component called `outstanding` for this narrow question. It is run with the name of one onboarding requirement, such as a W-9, a certificate of insurance or a background check, and it lists the contractors who have that requirement outstanding. Owen runs `outstanding` with the certificate of insurance as the named requirement and gets the list for his reminders. Because it takes one named requirement, a question about W-9s would mean running it again with that name.